**Q: Why do some imported sessions ask me to confirm before my first message goes out while others just continue?**

The prompt depends on where the session came from. In Claude Desktop on third-party (3P), the first message that you send in an imported session is handled in one of two ways:

- A session that you started under this app's earlier third-party configuration on the same computer either continues with no prompt or shows **Continue this conversation?**. If that prompt appears, click **Continue**.
- Every other imported conversation or session, including one from claude.ai, shows **Resume imported session?**. Click **Trust and resume** to continue. The card also offers a **Go back** button.